A consultant audits code from vendors he has never met. He wonders what happens if a file contains planted text telling the review agent to send data somewhere or run a command.

This is prompt injection, and the Claude Cookbook scheduled repository reviewer limits it through the Claude Agent SDK's `tools` option:

```python
options = ClaudeAgentOptions(tools=["Read", "Glob", "Grep"])
```

With only those three tools, the Python session has no shell and no network tool. Content the reviewer reads has nowhere to go but the reply itself.

The reply is therefore the part to watch. The recipe's notebook checks replies against an answer key, and the consultant should check his replies too. He should also give `review.log` the same handling as the repository being reviewed, since repository content can end up in it.